An organization on the Claude API that operates under zero data retention, abbreviated ZDR, sometimes needs 30-day retention in just one of its Workspaces. The Claude Console offers a per-Workspace data retention setting for that case. Eligibility is limited to Claude API organizations using ZDR, so organizations whose data is already retained for 30 days don't have the option.